# Troubleshooting: Some Claude Haiku 5.5 Requests Cost Five Times the Estimate

**Symptom.** A document summarizer on the Claude API was budgeted at $0.10 per million input tokens on Claude Haiku 5.5, yet its longest requests are billed at a much higher rate.

**Cause.** Claude Haiku 5.5 has two price tiers, chosen by prompt length. Prompts of up to 100,000 tokens get the lower rates. Above 100,000 tokens, each rate is multiplied by five.

Claude API prices are stated in USD per MTok, meaning per million tokens, and each model has five of them: base input, 5-minute prompt cache writes, 1-hour prompt cache writes, cache hits and refreshes, and output.

| Rate per MTok | Haiku 5.5, up to 100,000 | Haiku 5.5, over 100,000 | Haiku 4.5 |
| :-- | :-- | :-- | :-- |
| Base input | $0.10 | $0.50 | $1 |
| 5-minute cache write | $0.125 | $0.625 | $1.25 |
| 1-hour cache write | $0.20 | $1 | $2 |
| Cache hit | $0.01 | $0.05 | $0.10 |
| Output | $0.50 | $2.50 | $5 |

**Check.** Sort the expensive requests by prompt length and see whether they exceed 100,000 tokens. Compare output charges too, because the output rate moves from $0.50 to $2.50.

**Fix.** Budget the two groups of requests separately, or shorten prompts to 100,000 tokens or fewer where the task permits.

**A change that does not lower the rates.** Claude Haiku 4.5 lists a single set of prices, at $1 input and $5 output. Each of its rates is double the long-prompt rate of Claude Haiku 5.5 and ten times the short-prompt rate.